A ferry operator's Java backend contains a small helper that guesses the folder where the crew-rostering agent's saved notes will appear. It lowercases the name, swaps spaces for dashes, and has grown special cases for punctuation.

The helper can go. When a memory store (a beta Claude Managed Agents feature that keeps text documents across sessions) is attached, it's mounted as a directory under `/mnt/memory/` in the sandbox, and the platform reports the exact location on the session's memory-store resource. Read that field instead of constructing the path. Its spelling depends on the SDK language:

- `mountPath` in Java and PHP
- `MountPath` in C# and Go
- `mount_path` otherwise

The ferry backend takes `mountPath` from the resource of the session it created. Amazon Bedrock is an exception, because agents there reach a store through memory tools that the service runs, with no mounted directory.